**Q: So I've got an `anthropic_beta_skill` data block from the Anthropic Terraform provider in my config, and now I'm wondering what I actually get back. Can I see when the skill last changed, for instance?**

You can. The data source exposes six read-only attributes: `created_at`, `display_name`, `id`, `latest_version_id`, `source` and `updated_at`. The one you're after is `updated_at`, a string holding the ISO 8601 timestamp of when the skill was last updated. Its counterpart, `created_at`, is an ISO 8601 timestamp string for when the skill was created.

```hcl
output "skill_updated_at" {
  value = data.anthropic_beta_skill.example.updated_at
}
```

Among the other four, `id` is the skill's unique identifier, `display_name` is its human-readable label, `latest_version_id` identifies the newest Skill Version, and `source` describes where the Skill comes from.